# Questions about startup failures with the Anthropic git proxy on Claude Code self-hosted runners

These answers concern runners in Claude Code self-hosted environments, which run cloud sessions on your own infrastructure and are in public beta on Team and Enterprise plans.

**I turned on `--use-anthropic-git-proxy` with a capacity above one, and the runner exits. Why?**

The flag works only with `--capacity 1`. The proxy URL is per-session, and linked worktrees share origin, so the runner refuses the combination and prints:

```text
[runner:fatal] --use-anthropic-git-proxy requires --capacity 1 (the proxy URL is per-session and linked worktrees share origin). Omit --use-anthropic-git-proxy or set --capacity 1.
```

Either remove `--use-anthropic-git-proxy` or set `--capacity 1`.

**Where does that line appear?**

It goes to the runner's own output, so search its standard output and standard error, your platform's container logs, or the file named by `--log-file`. Most log lines carry a timestamp and `[self-hosted-runner]` at the front, which the sample above omits.

**My `--log-file` shows no reason for the exit. Is the reason lost?**

The reason may be on a line that begins with `error:`. The runner prints such a line before it opens the log file, so the terminal or the container logs are the places to find it.

**Can the proxy setup fail while the environment still looks fine?**

Yes. The proxy's credential setup, like `--configure-git`, runs after the runner registers with the environment. If such a step fails, the exited runner can remain listed for a few minutes, and the **Cloud environments** page can read **Healthy** even though no runner is picking up work. When sessions stay queued in an environment that looks healthy, check whether your supervisor is restarting the runner.